A developer studying the research-agent demo in anthropics/claude-agent-sdk-demos wonders how a company name typed after a command ends up inside the instructions the agent receives. The file `competitive-analysis.md`, which defines the demo's `/competitive-analysis` slash command, answers this in its opening lines:

```markdown
---
description: Perform competitive analysis on companies or products
argument-hint: "<company or product name>"
---

Perform a comprehensive competitive analysis on: $ARGUMENTS
```

The block between the `---` lines is frontmatter, metadata placed at the top of the file. It holds two fields: `description`, which states what the command does, and `argument-hint`, which shows that the expected input is a company or product name. Below the frontmatter, the prompt body refers to whatever the user supplies through the placeholder `$ARGUMENTS`.